Margins are thin at a verified vendor whose browser-extension reviewer runs on Claude Mythos 5.2. The developer has been told to cut model spending without shrinking the large inputs or long reports the product depends on.

Claude Opus 5.6 is worth a trial because the limits carry over. Both models have a 1M-token context window, 128K maximum output, a Moderate comparative latency rating and always-on adaptive thinking, in which the model decides how much to think.

The differences are these. Claude Opus 5.6 costs $4 input and $20 output per million tokens, half of the $8 and $40 for Claude Mythos 5.2. Its reliable knowledge cutoff is October 2026, later than June 2026 for Claude Mythos 5.2. Its default effort on the Claude API is `medium` instead of `high`. Matching specifications do not show matching results, so she compares both on real extensions.